**Q: Our changelog says "added Sonnet 4.5 via Bedrock" and I'd like to cite AWS's announcement next to it. Was that a press release or a docs page?**

It was a post on the AWS blog. The title is "Introducing Claude Sonnet 4.5 in Amazon Bedrock", and the address to put in your changelog is:

https://aws.amazon.com/blogs/aws/introducing-claude-sonnet-4-5-in-amazon-bedrock-anthropics-most-intelligent-model-best-for-coding-and-complex-agents/

That post introduced the availability of Claude Sonnet 4.5 on Amazon Bedrock. If your code calls Claude Sonnet 4.5 on the `bedrock-runtime` endpoint through an Anthropic SDK, one caution applies. The latest SDK version sends API version `2026-10-21` by default, and models numbered 4.6 or lower don't support it on Bedrock, so requests that send it can return a 400 error. Keep the SDK on the version you use today and pin it.